A hiring manager at an engineering firm distrusts automated candidate suggestions. He suspects that the ratings attached to them have little to do with who finally gets the job, and he wants evidence either way. One data point comes from Braintrust, an AI-powered recruiting platform that uses Claude to match candidates with opportunities. Anthropic's case study of Braintrust lists, among the results the company achieved with Claude, that close to 90% of hires came from matches rated as good or great. The figure describes where hires came from: of the people hired, nearly nine in ten had a match with one of those two ratings. It does not say what share of good or great matches ended in a hire, so the manager should keep that distinction when quoting it.